Looking things up in Shortcut from Claude is served by twelve tools. Iterations have `get_iteration`, `get_current_iterations` and `get_upcoming_iterations`, and stories have `get_story` and `get_story_history`. People and groups are covered by `get_member` and `get_team`. The last five are `get_doc`, `get_epic`, `get_file`, `get_objective` and `get_project`. Together they form the retrieval tools listed for the Shortcut plugin in the Claude marketplace.